**Q: I've been assuming the number from Claude's `count_tokens()` only reflects the user's message text, so I add my own padding for the system prompt and tool definitions. Is that right?**

No, that padding isn't needed when you count the exact request you plan to send. In the Claude API, the input token count that `client.messages.count_tokens()` returns covers everything in the request: the system prompt, the messages along with their files, and any tools. Two conditions are worth remembering. Files must be given to the counting call as base64, because token counting can't count a file sent by URL or by file ID. The number is also a count of input tokens, so you still need to leave room in the model's context window for Claude's answer.